**Are there more RBAC Groups, and how are they fetched?**

A client paging through the groups of a Claude Enterprise tenant with `GET /v1/organizations/rbac_groups` on the Claude API needs two answers from each response. Whether further results exist in the requested page direction is reported by a boolean called `has_more`. What to send in order to get the following page is a token, string or null, called `next_page`; it goes into the `page` query parameter of the next List RBAC Groups request. The RBAC Groups API serves Claude Enterprise organizations only.